**My understanding is that connecting Cloverleaf to Claude doesn't widen what I can see about coworkers, and that chats aren't saved. Is that correct?**

Both points match what Cloverleaf states in its Claude marketplace listing. On visibility, Cloverleaf says that everything in the integration is permission-scoped: the people and insights surfaced in Claude are only those that you are already allowed to see in Cloverleaf. Your existing Cloverleaf permissions therefore set the boundary. On storage, the listing's wording is that "no conversation content is stored." These are Cloverleaf's statements about its own integration for Claude.